# Troubleshooting: my Claude Code marketplace validates but still fails

**Symptom.** `claude plugin validate ./my-marketplace` passes, yet adding the plugin marketplace to Claude Code or installing one of its plugins doesn't work.

**Why this can happen.** A marketplace is a directory with a `.claude-plugin/marketplace.json` file listing plugins and their sources. The validator looks only at files within that directory, and some mistakes surface only at the add step or the install step. Work out which step failed, then match it below.

**Adding is refused with `The name '<name>' is reserved for official Anthropic marketplaces`.** The top-level `name` in `marketplace.json` exactly matches an official marketplace name, such as `claude-plugins-official`. Those names get through validation, and Claude Code rejects them when you add the marketplace. Choose a different name.

**Installing fails with `Source path does not exist: <path>`.** The plugin entry has a relative `source` pointing at a directory that isn't there, which validation lets through. The `<path>` in the message is the absolute location that Claude Code checked. Relative paths start from the marketplace root, the directory that contains `.claude-plugin/`, so a plugin stored in `my-marketplace/plugins/my-first-plugin` needs this value:

```json
"source": "./plugins/my-first-plugin"
```

**Installing fails for a plugin stored elsewhere.** Claude Code doesn't fetch a `github`, `git-subdir` or other remote source until the plugin is installed, so install time is when a wrong `repo` or `path` first appears. Compare those values with the real repository. The two shapes look like this:

```json
{ "source": "github", "repo": "your-org/my-first-plugin" }
```

```json
{ "source": "git-subdir", "url": "your-org/monorepo", "path": "tools/my-first-plugin" }
```